**"Learn to work agentically" in AI Fluency for Scientists**

"Learn to work agentically" is a part of AI Fluency for Scientists (beta) on Claude Academy. It points out that in a chat you direct every step, so the AI saves you time only while you are there. It then shows how to hand over a whole workflow and how to know whether the result can be trusted. Learners leave with a tested skill that does part of their work the way they would, and an agent that reports on their field every week.